`pagination.Page[...]` and `pagination.PageCursor[...]` are two generic page types that `List` methods return in the Anthropic Go SDK. `pagination.Page` is the result type when listing workspaces and workspace members. `pagination.PageCursor` is the result type when listing workspace rate limits, workspace service accounts and organization rate limits.

```go
// client.Organization.Workspaces.List
*pagination.Page[anthropic.Workspace]
// client.Organization.Workspaces.Members.List
*pagination.Page[anthropic.WorkspaceMember]
// client.Organization.Workspaces.RateLimits.List
*pagination.PageCursor[anthropic.WorkspaceRateLimit]
// client.Organization.Workspaces.ServiceAccounts.List
*pagination.PageCursor[anthropic.ServiceAccountWorkspaceMember]
// client.Organization.RateLimits.List
*pagination.PageCursor[anthropic.OrganizationRateLimit]
```